Sending `thinking: {type: "adaptive"}` in a Claude API request enables adaptive thinking, in which Claude controls both when it thinks and how much. The depth of thinking is determined anew for every request rather than fixed in advance by the developer. As a result, no token budget for thinking needs to be tuned. The setting applies to models that support adaptive thinking.

```
thinking: {type: "adaptive"}
```